Chloé, a site reliability engineer at a ticketing company, has been timing Claude agent work on Amazon Bedrock with her own start and stop timestamps. Her homemade stopwatch gives one number per session and tells her nothing about an individual line of work inside it.

Timing figures for a single thread appear in the example response of Get Session Thread (Amazon Bedrock). This endpoint of the Claude API's beta Managed Agents interface retrieves one execution thread of a session through `GET /anthropic/v1/sessions/{session_id}/threads/{thread_id}`. The example's `stats` object reports three values for the thread, `active_seconds`, `duration_seconds` and `startup_seconds`:

```json
"stats": {
  "active_seconds": 0,
  "duration_seconds": 0,
  "startup_seconds": 0
}
```

All three are numbers, and each is 0 in the example. Because a session has one primary thread plus zero or more child threads, Chloé requests each thread she cares about and charts its three values separately.